**Will my server get a follow-up frame when a tool finishes?**

*I expected a call frame, then a result frame.*

Results come through prompt frames. An Inference hooks tool call frame gives a Claude Enterprise organization's AI security server the arguments of each call and no output. You see a result only once it is sent back to Claude in a later prompt frame, where it normally appears as a `tool_result` block.

Coverage has gaps: some results are swapped for a placeholder, and some are left out. Claude Code and Cowork add another case. If a result comes in while Claude is busy with something else, it can be delivered in a `text` block of a `user` message, so scan those blocks as well.